Claude Managed Agents bills a session on two dimensions, tokens and session runtime. Every token a session consumes is charged at the standard rate listed for its model in Anthropic's model pricing, so an agent on Claude Opus 5.6 pays $4 per million base input tokens and $20 per million output tokens. Prompt caching multipliers carry over unchanged, and the cache read price depends on the model. Session runtime is a separate charge added to the token cost. These rates don't cover Amazon Bedrock, where AWS does the billing.